**Q: A teammate told me that drawing someone's video with `renderVideo` on a canvas is deprecated in the Zoom Video SDK for Web. True?**

Your teammate is correct. The Zoom plugin's navigation guide marks both canvas-based methods on the media `Stream`, `renderVideo(canvas, userId, ...)` and `stopRenderVideo(canvas, userId)`, as deprecated. The same `Stream`, obtained from `client.getMediaStream()`, offers a pair that carries no such mark. `attachVideo(userId, quality)` returns a `VideoPlayer`, and `detachVideo(userId, element?)` returns either a single `VideoPlayer` or an array of them (`VideoPlayer | VideoPlayer[]`), so code that uses the result of detaching should handle both forms.

```js
client.getMediaStream().attachVideo(userId, quality);
client.getMediaStream().detachVideo(userId);
```